**Q: I copied the token function from the Zoom plugin's Cobrowse guide and assumed the tokens would last a whole day. Is that how long they're good for?**

They last one hour. The example `generateCobrowseToken(userId, userName, roleType)` function, in the Cobrowse SDK get-started guide of the Zoom plugin in Anthropic's knowledge-work-plugins repository, sets `iat` (issued at) to the current time in seconds and `exp` (expiry) to 3600 seconds later:

```javascript
const iat = Math.floor(Date.now() / 1000);
const exp = iat + 3600; // 1 hour
```

Dividing `Date.now()` by 1000 and rounding down gives the current time in whole seconds. Both values go into the JWT payload, so a token produced by this example function for the Zoom Cobrowse SDK is valid for one hour from its creation.